The Meeting SDK Android runbook in the partner-built Zoom plugin for Claude sets an order for user interface work. It says: "Choose default/full UI first, then move to custom UI after stable join/start." A custom interface therefore comes second, once joining or starting a meeting already works stably with the default, full UI. The advice is part of the runbook's first check, on the integration surface.